**The Claude Certification Track: An Overview**

Anthropic offers role-based Claude certifications to members of the Claude Partner Network, a program that firms can apply to join. Each credential is named for a role, which is Associate, Developer or Architect, and for a tier written after a colon, which is either Foundations or Professional.

Claude Certified Architect: Foundations was available before the others. Anthropic later announced three additions: Claude Certified Associate: Foundations, Claude Certified Developer: Foundations, and Claude Certified Architect: Professional. With those three joining the existing Architect credential, Claude Partner Network members can earn four role-based Claude certifications in total. Three of the four are Foundations credentials, one for each role, and the Architect role also has a Professional credential.

The exams behind these certifications are proctored, meaning that they are supervised, and they are identity-verified, meaning that the candidate's identity is checked. Pearson Professional Assessments delivers them. A candidate who passes receives a digital badge. According to Anthropic, this lets a services firm show that its practitioners can design and deliver Claude solutions for clients.

Eligibility runs through membership. The certifications are available to Claude Partner Network members, so a firm outside the network that wants its staff certified can apply to the Claude Partner Network.